**Q: Any way to sanity-check my AWS trust policy for Claude Tag without touching the live connection?**

Yes. For an AWS role connected through Claude Tag's Federated agent access, find the role's row in the **Cloud roles** table and use **Check trust policy**. Paste in your trust policy, and the tool checks it against that connection's token format. The check runs in your browser and doesn't change the connection. It is different from the connection check that the console offers for gateways, which AWS roles don't have. Anthropic doesn't review your trust policy, so verify the rest of the setup yourself, for example by asking Claude for a small request in a channel where the connection applies and checking your logs.